After editing the list of trusted token signers, a contractor named Tomasz restarts his client's copy of the Claude Tag gateway sample (anthropics/claude-tag-wif-gateway-sample), and it will not come up. He had typed one address with a slash at the end.

The sample has strict rules for accepted issuers, the parties whose tokens it trusts. Every entry must be an https URL with no trailing slash, and the gateway refuses to start on a malformed list. Matching is exact as well: a token's `iss` claim, which names its issuer, must equal an entry exactly. Tomasz should write `https://identity.anthropic.com/agents`, without the final slash, in `CLAUDE_TAG_ISSUERS`.

Each listed issuer gets a separate key set, fetched from that issuer's own discovery document at `<issuer>/.well-known/openid-configuration`. The `iss` claim chooses the key set, so a key published by one issuer never verifies a token that names another.